**What fields does the attestation object have in Compliance API security posture results?**

In the response to `GET /v1/compliance/organizations/{organization_id}/security_posture`, each control's `attestation` is either `null` or an object with four fields:

- `state` (string or null): whether the attestation is in effect.
- `attested_at` (string, RFC 3339, UTC): when the attestation was made.
- `comment` (string or null): the note saved with it, up to 2,000 characters.
- `attested_by` (object or null): the person who attested.

```json
"attestation": {
  "state": "in_force",
  "attested_at": "2026-10-20T15:04:00.220114Z",
  "comment": null,
  "attested_by": {
    "type": "user_actor",
    "user_id": "user_01WxYzAbCdEfGhJkMnPqRsTu"
  }
}
```

A `null` comment has two possible causes. Either no comment was saved, or the response's top-level `comments_status` has a value other than `available`. Check `comments_status` before concluding that the attester wrote nothing.